Ingrid, a data analyst at a hotel group, has been asked to design a table for tracking the company's Claude API keys. She needs to know what information a key record carries before she picks the columns.

The List API Keys endpoint of the Claude API, `GET /v1/organizations/api_keys`, returns key objects in its `data` array. In Anthropic's example response, a key object has eleven fields. Identification comes from `id` (such as `apikey_01BcDeFgHjKmNpQrStUvWxYz`), `name` and `type`, which is `"api_key"`. The timestamps are `created_at` and `expires_at`. The `created_by` field is an object with its own `id` and `type`. The remaining fields are `key_type`, `partial_key_hint`, `principal`, `scope` and `status`.

In that example, `principal` and `scope` are nested objects like `created_by`, so Ingrid plans to split them into several columns.